Distinct user segments often come to light where research data disagrees with itself. For that reason, a contradiction among interviews, surveys or feedback deserves interest and should not be regarded as an inconvenience. This view is held by the synthesize-research skill, which guides Claude through synthesizing user research as part of Anthropic's product-management plugin.